Scanned comic pages stream into an alt-text agent running on Claude Haiku 4.5. Its developer worries that the model tracks only words when judging how much room remains and will be caught out by the artwork.

Context awareness, the automatic tracking of remaining context on Claude Haiku 4.5 and Claude Sonnet 4.5 only, already accounts for it: image tokens are included in the budgets. The budget equals the context window available to the request, 200k tokens on both models, so the Claude API places this tag in the system prompt:

```xml
<budget:token_budget>200000</budget:token_budget>
```

The developer does not write the tag or adjust it for pictures, because the API injects it. Claude Sonnet 4.5 is retired on Anthropic-operated platforms, and partner-operated platforms follow their own retirement schedules.